**Q: I copied our plugin marketplace repo for a second team and added both in the Enterprise Admin Console, but Claude Desktop only picks up one. Why?**

Compare the `name` value in the two `marketplace.json` files. Claude Desktop installs only one marketplace of each name, so a copy that kept the original `name` collides with it. Give every plugin marketplace that you deploy through the Enterprise Admin Console for Claude Desktop 3P a different `name` in its `marketplace.json` file. This matters especially with per-group permission policies, because one user can receive marketplaces from several policies and from the organization-wide list at once, and only one of each name gets installed.